When a user mentions PDFs, forms or document extraction, Claude should be able to recognize that a PDF-handling Agent Skill applies. The author makes this possible by writing those triggers into the Skill's metadata, right after a sentence listing what the Skill can do:

```yaml
description: Extract text and tables from PDF files, fill forms, merge documents. Use when working with PDF files or when the user mentions PDFs, forms, or document extraction.
```

This two-part shape, capabilities followed by a "Use when" clause, is a pattern for an effective `description` field in `SKILL.md` frontmatter.